**Wiping a snapshot's text while keeping who and when**

In Claude Managed Agents (beta), the text held in a memory store's historical snapshot (a memory version) can be removed without losing the record of who made the change and at what time. After the call, the actor and timestamps remain, while `path`, `content`, `content_size_bytes` and `content_sha256` have been cleared. The request that does this is:

```
POST /v1/memory_stores/{memory_store_id}/memory_versions/{version_id}/redact
```

Its operation name is RedactMemoryVersion.